The `print_classification` tool in the Claude Cookbook's JSON extraction recipe (April 3, 2024, Anthropic Python SDK) has no category list in its schema; each category's `name` is simply a string. The predefined categories come from the prompt, in the sentence that follows the instruction to use the tool.

```python
query = f"""
<document>
{text}
</document>
Use the print_classification tool. The categories can be Politics, Sports, Technology, Entertainment, Business.
"""
```